The go-to-market agent piloted by Cox Communications and Accenture was given room to define its own process rather than follow scripted steps. Per Anthropic's case study of June 29, 2026, it tunes itself against goals like qualified-opportunity conversion and velocity, and it carries lessons forward through persistent memory. People do not run the funnel in this pilot; their role is to validate, oversee, and audit it.